**I pictured the Claude API ramp limit as one fixed number per tier. Why does ours keep moving?**

It moves because it follows your own traffic. A ramp limit caps how fast your organization's token usage on a model can grow, and it equals your highest per-minute usage of that model in the recent past plus an increment called a step. Each minute you can go up to a step above that peak, so the limit climbs as successful usage grows. After a period of lower usage, it comes back down. Two bounds contain the movement: the limit stops rising at your rate limit, and it never falls below a starting amount, even if you haven't used the model recently.